**Q: What is `claude-fable-5-2-fast`? A colleague put it in our Foundry config and I'd only ever seen `claude-fable-5-2`.**

It's the model ID for Claude Fable 5.2's fast mode on Claude in Microsoft Foundry. On that platform you pick fast mode by choosing the deployment rather than by setting a request parameter. Send requests to a `claude-fable-5-2-fast` deployment and leave `speed` out of the request.

That differs from the Claude API, where a Messages API request to `claude-fable-5-2` opts in with `speed: "fast"`. Note the condition as well: on Microsoft Foundry, Claude Fable 5.2 fast mode is supported for deployments hosted on Anthropic.